Too many choices reduce conversions, according to the marketing plugin in Anthropic's knowledge-work-plugins repository, and this is its stated reason for keeping to a single main request of the reader. In practice, a web page or a marketing email should carry one primary call to action. The recommendation is found in the call-to-action principles of the plugin's content-creation skill.